"How to scale agentic coding across your engineering organization" is Anthropic's guide to team-wide adoption of tools like Claude Code, and among its prompting habits is to start simple and refine iteratively. The example begins with "Create a basic user login form," continues with "add input validation," and then asks to "implement password strength requirements." Anthropic says this progression tends to work better than specifying everything at once.